**Q: I figured the environment secret for our Claude Code self-hosted runners was set-and-forget. A coworker says it expires. How would I know when?**

Your coworker is right. On v2.1.346 or later, the runner exposes `claude_code_self_hosted_runner_environment_secret_expiration_timestamp_seconds` among its Prometheus metrics at `GET /metrics`. The value is the Unix time at which that runner's environment secret expires.

Create a new secret on the environment's **Configuration** tab before that moment, since no runner can register with an expired secret. One exception to plan for: the series is absent on a runner that was started with a work order, so don't expect it from those runners. Self-hosted environments are in public beta on Team and Enterprise plans.